**Common misconceptions about public links to Claude chats**

On Free, Pro, Max, and Ultra plans, a public link shares a snapshot of a Claude chat. Several beliefs about these links are wrong.

*"Only Claude users can open it."* No account is required. Whoever holds the link can view the snapshot.

*"My friend can pick up the conversation from there."* Viewers can only read; they cannot continue the chat.

*"I sent it to one person, so it's private."* It remains public. A privately sent link won't reach search results on its own, but there is no way to limit it to specific people, and the recipient can forward or post it.

*"Nobody can find a random link."* Guessing it isn't possible, since each link is a long random string, and Anthropic publishes no directory or sitemap of shared chats. A link posted on a public site such as a blog, forum, or social feed is different: anyone who finds it there can open it, whether you or a recipient posted it.

*"My account figures are hidden from viewers."* If Claude used your linked accounts in Personal Finance during the chat, anyone with the link can read any figures from those accounts in your messages and in Claude's responses. A chart or artifact Claude made is visible as well, figures included.

The working rule is to treat a public link as public: if you wouldn't post the contents on the open web, don't share them this way.